A journalist covering classroom technology asks whether education companies adopt AI for its own sake or for a purpose they already had. Tim Novikoff, founder of the elementary-school tutoring platform Super Teacher, which builds with Claude, gave his answer in Anthropic's case study: "Our goal with AI is the same as our goal with everything: serving children with high quality private tutoring at home, and differentiated instruction in the classroom." He continued, "AI is simply a tool to help us achieve this mission." The mission therefore has two settings, home tutoring and classroom teaching adapted to individual students, and Novikoff placed AI in a supporting role to both.